**After `az identity create`, which outputs should my setup script save for Claude API access from AKS?**

Save two values from the user-assigned managed identity. Workload Identity Federation on Azure Kubernetes Service (AKS) uses them in separate places.

```bash
IDENTITY_CLIENT_ID=$(az identity show \
  --resource-group <RESOURCE_GROUP> \
  --name claude-inference-identity \
  --query clientId -o tsv)

IDENTITY_OBJECT_ID=$(az identity show \
  --resource-group <RESOURCE_GROUP> \
  --name claude-inference-identity \
  --query principalId -o tsv)
```

The Client ID belongs on the cluster side: put it in the Kubernetes service account annotation, and the `azure-workload-identity` webhook injects it into the pod as `AZURE_CLIENT_ID`. The Object (principal) ID belongs on the Anthropic side: it appears as the `oid` claim in the Microsoft Entra token, which your Anthropic federation rule matches. Note that the CLI query calls it `principalId`, while the token calls it `oid`.